**Q: Fresh VM, fresh Claude Code install. `claude --bg --permission-mode bypassPermissions` is refused. What am I missing?**

You haven't yet accepted the `bypassPermissions` warning, the dialog that asks you to take responsibility for actions taken without permission checks. A background session honors your acceptance when it's recorded in user or managed settings, and with no acceptance recorded the command is refused.

Accept the dialog in an interactive session first:

```bash
claude --permission-mode bypassPermissions
```

Accepting sets `skipDangerousModePermissionPrompt` to `true` in `~/.claude/settings.json`. After that, run your `--bg` command again.